Two founders of a hiking-trail app disagree over lunch about where the trail descriptions they generate actually get handled. One says AWS, since that is who bills them. The other says Anthropic. They use Claude Platform on AWS, with a prototype workspace made in August 2026 and a production workspace made that October.

Each is partly right. Anthropic is the party that processes and stores content such as prompts and outputs, and it does so on AWS infrastructure. The creation date adds an exception: for workspaces created before September 18, 2026, 00:00 UTC, Anthropic might process and store that content outside AWS. The August prototype falls under the exception and the October workspace does not. For details on how content and metadata are processed and stored, they can read Anthropic's data use policies at https://www.anthropic.com/legal.